Silence from a Claude Platform organization webhook endpoint (beta) doesn't always mean that nothing happened. The endpoint's signing secret, name, or description may be encrypted with the encryption key of your organization's default workspace. If that key fails, you might receive no events at all until it's working again. The gap can swallow the very event that would have announced the problem, the key's own `external_key.failed`.